On-demand compaction always gives its summarizer the complete conversation, earlier thinking included. That holds on the Claude API beta `compact-2026-09-04` whether the server's summarization prompt or custom `instructions` are in use. Threshold compaction, a separate form of compaction, behaves differently in one case: with custom instructions on models with preserved thinking, it leaves earlier thinking out of what the summarizer reads.